A marketing agency runs separate Claude integrations for several client brands. When a tagline turns up in a shared folder with no label, the lead developer wonders whether the mark in AI-generated text could reveal which integration or team produced it, which would save building an internal log.

That plan won't work. Anthropic's text watermark, carried by text from supported Claude models, holds no information about the developer or the organization that made the request. No account, team, or company name is encoded in it, and it adds no hidden characters or extra tokens to the text.

To trace a tagline back to a brand or a teammate, the agency needs its own records, such as a note of the client and author saved beside each generated draft. The watermark cannot stand in for that bookkeeping.